# Questions from the help desk: "It changed, and I didn't touch it" in Claude for Government

**Where did the Design and Slides settings go?**
They are still on the **Config** page. Claude for Government release 2026.11.24.1 placed them together in a new **Artifact types** group under **Product availability**.

**Why does Claude Desktop show no connector widgets or website icons?**
Check **Block nonessential services** on the **Config** page. Release 2026.11.24.1 added the setting, and it is off by default. When an administrator turns it on, Claude Desktop goes without optional features, among them connector widgets, connector and website icons, and some file previews.

**Why doesn't Claude Code run our `proxyAuthHelper` command?**
See whether the organization's **Config** page has a **Claude Code** section. For organizations without one, a breaking change in release 2026.11.24.1 stopped the Claude Code command-line tool from running helper commands such as `proxyAuthHelper`.

**Our devices' managed settings include `permissions.defaultMode`, but Claude Code disregards it. Why?**
The same breaking change applies. In organizations with no **Claude Code** section on the **Config** page, the command-line tool ignores keys such as `permissions.defaultMode`, `modelPicker`, and `policyHelper` in devices' managed settings.

**Claude Code no longer calls `api.anthropic.com` before a web fetch. Is something broken?**
No. In those same organizations, release 2026.11.24.1 removed that contact: after sign-in, the tool fetches a web page without reaching `api.anthropic.com` first.

**I only edited a connector's server URL. Why must I enter its headers again?**
Release 2026.12.02.1 changed the **Connectors** card to do this for connectors that use **Header (shared secret)**. Changing the server URL of such a connector triggers a fresh request for the headers, so have them ready before you edit.